**`allowedEgressHosts` and `workspaceVmDiskSizeGB`: renamed keys**

`allowedEgressHosts` (Allowed egress hosts) and `workspaceVmDiskSizeGB` (Workspace VM disk size) are Capabilities keys in the managed configuration of Claude Desktop on 3P (third-party). Both had other names before version 19.28495.0. `allowedEgressHosts` was `coworkEgressAllowedHosts`, and `workspaceVmDiskSizeGB` was `coworkVmDiskSizeGB`. Each key carries the Admin Console badge and therefore also works with Admin Console deployments.